**Recipe: an append-only transcript for the Claude Messages API (Python SDK)**

**Goal.** Hold a multi-turn conversation with Claude Opus 5.6 (`claude-opus-5-6`). The Messages API is stateless by default, so the application owns the transcript and sends all of it each time.

```python
import anthropic

client = anthropic.Anthropic()
transcript = []

def say(text):
    transcript.append({"role": "user", "content": text})
    message = client.messages.create(
        model="claude-opus-5-6",
        max_tokens=1024,
        messages=transcript,
    )
    transcript.append({"role": "assistant", "content": message.content})
    return message
```

**How it works.** Between one request and the next, `transcript` gains two entries: an `assistant` message with the response's `content` array, untouched, and the new `user` message.

**Rules to keep.** Store the whole array instead of extracting its text. During tool use, the `thinking` and `tool_use` blocks must return to the API as they came. Never rewrite earlier entries either. The messages, `system` and `tools` of a sent request should stay the same for the rest of the conversation, because otherwise a model with preserved thinking can return a 400 error when it gets `thinking` blocks back.

**Variation: message threads (beta).** With a thread, the API keeps the conversation and each later request carries just the new messages. The `transcript` list stays in the design, since threads are best-effort and short-lived:

- Expect expiry 5 minutes after the last response that the API stored.
- The API deletes any thread no more than 1 hour after it was last used.
- A 404 error with `thread_not_found` in `error.details.error_code` is the signal to resend the complete `transcript` and begin a new thread.